**Q: I'd like my deployed agent to consult a memory store without being able to change it. Is read-only the default in Managed Agents?**

No, the default `access` is `read_write`, so you have to ask for read-only explicitly. In the beta `POST /v1/deployments` request, add a `memory_store` entry to `resources` and set `access` to `read_only`, which mounts the store as a read-only filesystem:

```json
{
  "type": "memory_store",
  "memory_store_id": "memstore_abc123",
  "access": "read_only"
}
```

The `memory_store_id` starts with `memstore_`, and the store must belong to the caller's organization and workspace. A store that lives in another workspace can't be attached this way. Those two values, `read_write` and `read_only`, are the only access modes.